A fantasy map lore agent runs long sessions on Claude Managed Agents. Its creator wants all of its model calls served from the US, apart from occasional experimental sessions, and can't see where a location would go because she never writes the individual model requests.

In Managed Agents, the location is set on the agent. Putting `inference_geo` in the agent's model configuration pins the geography that serves model requests for every session running that agent. The value `"us"` keeps inference on US-based infrastructure, and `"global"` lets it run in any available geography. The parameter is supported on Claude 4.6 and later models.

For the experiments, she overrides the pin when creating the session, which applies to that session. If she removed the pin, the agent would follow the workspace's default inference geo on each request, the value held in `default_inference_geo`.